**Q: I think the second compliance template in the clinical-trial-protocol skill is the one that mentions the NIH award terms. Can you confirm?**

Confirmed. The skill, in Anthropic's anthropics/healthcare repository, offers two template Statements of Compliance. The second says that the trial will follow International Conference on Harmonisation Good Clinical Practice (ICH GCP), the applicable United States Code of Federal Regulations (CFR), and the Terms and Conditions of Award of a National Institutes of Health (NIH) Institute or Center (IC). The IC is left to be filled in, with the placeholder `<specify NIH Institute or Center (IC) >`.

This template also states that all personnel involved in the conduct of the study have completed Human Subjects Protection and ICH GCP Training.